The team-chat skill, part of the partner-built Zoom plugin in Anthropic's knowledge-work-plugins GitHub repository, describes a three-part pattern for multi-step workflows on the Zoom Chatbot API. First, the chatbot sends a card with buttons, which is step 1 of the workflow. When a button on that card is clicked, the app updates its stored state and responds with the step 2 card. The same cycle of click, state update and next card then repeats until the workflow reaches completion.